**A Claude skill from plan to release: four checkpoints**

Anthropic's Complete Guide to Building Skills for Claude includes a quick checklist for validating a skill, which is a folder containing a `SKILL.md` file of instructions. The checklist runs in four stages.

**Stage 1: before starting.** The builder identifies 2-3 concrete use cases and the tools needed, whether built-in or MCP. They review the guide and example skills, then plan the folder structure. The guide offers a shortcut: let the skill-creator skill generate a first draft, then run through the checklist to catch anything missed.

**Stage 2: during development.** Some checks concern format. The folder name is in kebab-case (lowercase words joined by hyphens), and the file is spelled exactly `SKILL.md`. Its YAML frontmatter, the block of fields that describes the skill, has `---` delimiters. The `name` field is kebab-case with no spaces and no capitals, the `description` covers WHAT the skill does and WHEN to use it, and no XML tags (< >) appear anywhere. Other checks concern content: instructions are clear and actionable, error handling is included, examples are provided and references are clearly linked.

**Stage 3: before upload.** The builder tests that the skill triggers on obvious tasks and on paraphrased requests, and verifies that it doesn't trigger on unrelated topics. Functional tests must pass, tool integration must work where applicable, and the skill is compressed as a .zip file.

**Stage 4: after upload.** Testing moves to real conversations. The builder monitors for under-triggering and over-triggering, collects user feedback, iterates on the description and instructions, and updates the version in the metadata.